How many skills you are packaging affects how to arrange an archive for upload to Claude Tag. With just one skill, you can place `SKILL.md` at the top level, provided its frontmatter declares the plugin's components. Otherwise each skill sits at `skills/<name>/SKILL.md`, and a manifest goes either at the root of the archive or, together with the skills, inside one top-level folder:

```text
my-plugin/.claude-plugin/plugin.json
my-plugin/skills/<name>/SKILL.md
```

That manifest file is `.claude-plugin/plugin.json`, part of the Claude Code plugin format that the upload requires.